**Claude Opus 5 review findings and how prompts can suppress them**

Claude Opus 5 finds real bugs at a high rate per review pass, and its additional findings are mostly real issues rather than false positives. Restrictive wording can work against this. Told to "be conservative" or to "only report high-severity issues," the model might obey literally and report less. The better design asks Claude Opus 5 to report everything and moves the filtering into a separate pass.